**Streaming a Zoom Video SDK for Linux session over RTMP**

Going live over RTMP takes an RTMP URL, a stream key and a broadcast URL, passed in that order to `startLiveStream()` once `canStartLiveStream()` has returned `ZoomVideoSDKErrors_Success`. Ending the stream is done with `stopLiveStream()`, the boolean `isInLiveStreamingMode()` tells whether streaming is active, and a delegate that implements `onLiveStreamStatusChanged()` is notified of changes. Per the singleton-hierarchy guide in the partner-built Zoom plugin of anthropics/knowledge-work-plugins, the object for this job is the Live Stream Helper, `IZoomVideoSDKLiveStreamHelper`, from `getLiveStreamHelper()`.

```cpp
IZoomVideoSDKLiveStreamHelper* stream = video_sdk_obj->getLiveStreamHelper();

bool isStreaming = stream->isInLiveStreamingMode();
stream->stopLiveStream();
```